Between 5 and 10 terminal tabs, extra panes for viewing things like diffs, and agents usually working in the background make up one engineering leader's Claude Code setup. The Max sessions are laid out as a matrix, with Claude sessions and matching terminals spread over a set of work trees. Spotify's Niklas Gustavsson described this arrangement to Boris Cherny on Office Hours and rated it a "fairly vanilla" way to use Claude Code.